**How a skill ends up with a member's claude.ai skills**

Much of a researcher's work, such as conversation history and project files, is kept in a local folder that Anthropic doesn't host or sync. One thing that Anthropic does receive and store, alongside the member's existing claude.ai skills, is a custom skill once the member publishes it from the Claude Science desktop app.